**Getting an organization plugin onto the Plugins page**

For users of Claude Desktop on 3P to see an organization's plugin on the **Plugins** page and install it, an administrator can push the plugin's folder to every device with an MDM (device management) or software-distribution tool and then relaunch the app. The destination must be created first on each device, with changes limited to administrators. That destination is the organization plugins directory, `org-plugins/`. A plugin configured to install automatically doesn't wait for users to install it from the page.